**If I uninstall self-hosted Claude Managed Agents from Kubernetes, do old, finished sessions keep their files? And what about my Postgres?**

No session keeps its files, regardless of age, so copy out whatever you need before starting. The uninstall deletes the `cma` and `cma-server` namespaces along with all their contents. That covers the Secrets, the sessions' `/workspace` volumes, and any database that lives inside either namespace.

A PostgreSQL database located outside those two namespaces is left untouched. If you plan to use that outside database again, remember that the Secrets holding its password and encryption keys are among the things deleted, so save those values beforehand as well.